A few lines are enough to record a bid decision, provided they state why. Declining means citing the requirement that disqualifies the organization and noting when the opportunity could become a target. Proceeding means a line each on eligibility, mandatories, mechanics, capacity and odds, followed by a close such as "Recommend go. Flag: get the DOE portal password confirmed this week." Both patterns appear as sample write-ups in the go/no-go reference of the grant-rfp-writer skill, part of Anthropic's Small Business plugin.